**Q: I closed the Connect storage dialog while waiting on our customer. Do I have to start over, and when can a workspace use the bucket?**

You don't need to restart. In the Claude Console, click **Finish setup** beside the customer's Enterprise Frontier Safeguards (EFS) bucket, then click **Test setup**. Run the test only after the customer confirms that they ran the setup on their side.

Timing depends on the provider. For Google Cloud Storage, wait 10 minutes after that confirmation so the grants take effect, then test. That wait is specific to Google Cloud Storage. With either Amazon S3 or Google Cloud Storage, you can't select the bucket for a workspace until the test passes.